# Review comments on a Claude Compliance API rollout plan

A team that uses both Claude Enterprise and Claude Platform drafted a plan for sending Claude activity to security tools through the Claude Compliance API. The reviewer's comments follow each quoted line.

> "We will collect prompts and responses from Claude Platform."

This will not work. Conversation content is not available through the Compliance API for Claude Platform. What it does provide is activity feed events: admin and system events (member and workspace changes, API key creation, account settings) and resource events (file creation, downloads, skill changes).

> "Microsoft 365 add-in sessions are covered."

Add the conditions. Session content from the Claude for Microsoft 365 add-ins for Excel, Word, PowerPoint and Outlook, and from Claude Science, is in beta and applies to Claude Enterprise. It contains prompts and responses, and the add-ins also contribute drafted emails, formulas and document text.

> "BigID and Akto do the same job."

Describe them separately. BigID concentrates on files: it shows each file shared with Claude and pinpoints sensitive attributes as soon as a risky one is uploaded. Akto covers Claude Enterprise chats, files, connectors and projects, and it detects prompt injection and policy violations in addition to sensitive-data exposure.

> "Axonius will normalize events for our SIEM."

That description matches Beacon Security. Its Claude connector normalizes and enriches Claude Enterprise activity and compliance data for security agents, SIEMs (security information and event management systems), data lakes and compliance archives. Axonius places Claude Enterprise in the Axonius Asset Cloud and reconciles directory and access artifacts with other assets and exposures, revealing coverage gaps, drift and identity risk.